The builder of a livestock-feed purchasing agent wants to look back over a month and see why certain calls were held or refused. His draft logger throws an exception on any value missing from its switch statement.

Tool-use events in Claude Managed Agents (beta, TypeScript SDK) carry `event.evaluation`, and logging it, `type` plus `reason_code`, gives him that audit record. The throwing default has to go, because a client must tolerate a `type` or `reason_code` that it doesn't recognize. It should branch on known values and pass the rest through:

```ts
function label(reasonCode: string) {
  if (reasonCode === 'high_risk') return 'High risk'
  if (reasonCode === 'indeterminate') return 'Indeterminate'
  return reasonCode // unknown: keep as is
}
```

Those two codes are the ones found at `evaluation.evaluated_permission.reason_code` when the server denies a call under the `auto` permission policy. An unfamiliar value still gets stored exactly as received.